**Tools work, but I can't find `toolRunner` in my Vertex client**

I'm learning tool use with Claude on Google Vertex in TypeScript. The project I inherited uses version 0.12.0 of Anthropic's Vertex SDK. Tools are supported there, so shouldn't the `toolRunner` helpers be too?

**Answer:** The two came more than a year apart. The Anthropic TypeScript Vertex SDK added support for tools in version 0.4.0, released on 2024-05-30. Client support for the `toolRunner` helpers followed in version 0.14.0, released on 2025-09-17. Your 0.12.0 (2025-07-03) sits between those releases, which explains why it has tools and lacks the helpers. Upgrade to 0.14.0 or later to use `toolRunner`.